**`extract_result_tag()` and grading only the final answer**

`extract_result_tag()` is a Python helper in the Claude Cookbook's agentic search harness that pulls just the final answer out of a Messages API response, namely the text Claude was instructed to wrap in `<result>` and `</result>` tags. Only that text should go to the grader. The full response also holds planning prose and search summaries, and passing those to the grader inflates both false positives and false negatives.

```python
from utils.agentic_search import extract_result_tag

final_text = "".join(
    b.text for b in response.content if getattr(b, "type", "") == "text"
)
answer = extract_result_tag(final_text)
```